To see Claude's steps and progress notes in Cowork or Chat on a third-party (3P) deployment of Claude Desktop, click the single status row that holds them. They moved there on 2026-11-03 in v4.16336.0. That release also refreshed the app's colors, icons and type, an update it called the new Claude look.